After a user has answered questions posed with the AskUserQuestion tool, each answer has to be matched to its setting. One example does the matching by position, counting from zero and using string keys. Whether the plugin is enabled, Yes or No, comes from `answers["0"]`. The validation mode, which is Strict, Standard or Lenient, comes from `answers["1"]`. This lookup is the "Parse Answers" step of `create-settings-command.md`, the example command in the plugin-settings skill of Anthropic's plugin-dev toolkit for Claude Code.